# Design note: a client wrapper for Delete Service Account Workspace Member

This note describes a small wrapper around the Claude API's beta endpoint for removing a service account from a workspace, `DELETE /v1/organizations/workspaces/{workspace_id}/service_accounts/{service_account_id}`. The caller supplies an `org:admin` OAuth access token, since Admin API keys are not accepted.

**Inputs.** The wrapper takes two required strings, one for each path parameter: `workspace_id` identifies the workspace and `service_account_id` identifies the service account. It also exposes the endpoint's two optional headers as pass-through settings. `anthropic-version` is modeled as a single string, and `anthropic-beta` as an array of AnthropicBeta values.

**Success type.** A 200 response parses into an object of this shape:

```json
{
  "service_account_id": "service_account_id",
  "type": "service_account_workspace_member_deleted",
  "workspace_id": "workspace_id"
}
```

The ID values above are placeholders. Real responses carry tagged IDs, whose prefix shows the kind of object: `svac_...` in `service_account_id` and `wrkspc_...` in `workspace_id`. Each is the ID that the delete request named. The wrapper returns this object as is and makes no claim that access ended, because a delete against the implicit default-workspace membership is a no-op that also returns 200.

**Error handling.** The wrapper reads `error.details.error_code` from the body of a failed response when it is present. One endpoint-specific value needs its own branch: `sandbox_egress_restricted`, which arrives with HTTP status 403. Other failures are passed up as the general HTTP errors that any Claude API method can return. For a 400, the wrapper's message mentions that archived workspaces produce this status, so the caller knows to check the workspace's state.